**What number do I use for Claude Tag transcript expiry?**

*Scheduling exports from the Claude Compliance API. How many days do Claude Tag transcripts last? Same as other cloud sessions?*

There is no number to schedule against. Claude Tag session transcripts have no default retention period, and neither do other remote session transcripts (sessions that run in the cloud).

Claude Tag transcripts end on events instead. Three actions delete them:

- removing a channel
- deleting the channel in Slack
- disconnecting a Slack workspace

After any of these, the Compliance API cannot return the transcripts. If you must retain them, write them to your own archive at the moment you ingest them, without waiting for an expiry date.